Marisol runs the website of a garden center, and she wants customers to upload a photo of a sick plant along with a typed question and get a written reply back. She needs to know which request on the Claude platform accepts both pictures and words and returns an answer.

The beta Messages API covers this with its Create a Message endpoint:

```
POST /v1/messages
```

The caller sends a structured list of input messages, and those messages can hold text, images, or both together. The model then generates the next message in the conversation. For Marisol, the customer's photo and question go in as input content, and the generated message is the reply her site displays. A text-only question uses the same endpoint, since image content is allowed but not required.